**What's the getter for end-to-end encryption in the Zoom Windows Meeting SDK? I've seen it spelled differently in the Zoom plugin's docs.**

The Windows Meeting SDK architecture guide in the Zoom plugin, part of Anthropic's knowledge-work-plugins repository, names it in two ways. Its code example obtains an `IMeetingEncryptionController` from the meeting service with `GetInMeetingEncryptionController()`:

```cpp
IMeetingEncryptionController* encryptionCtrl = meetingService->GetInMeetingEncryptionController();
```

Its numbered controller list, dated to SDK v6.7.2, gives `GetMeetingEncryptionController()` for E2E encryption, without the "In". Since the two spellings differ, the SDK's `.h` header files, which the guide directs developers to read when implementing a feature, are the place to confirm the name.